**Q: Filing a ticket with our GCP admins for EFS storage. Exact allowlist, please?**

For Enterprise Frontier Safeguards (EFS, in beta) customer-owned storage on Google Cloud, eight accounts must be allowed when domain-restricted sharing is on. Seven belong to Anthropic:

```
anthropic-efs-ingest@anthropic-storage-us.iam.gserviceaccount.com
anthropic-efs-read@anthropic-storage-us.iam.gserviceaccount.com
anthropic-efs-maintenance@anthropic-storage-us.iam.gserviceaccount.com
anthropic-efs-media-erasure@anthropic-storage-us.iam.gserviceaccount.com
anthropic-efs-verify@anthropic-storage-us.iam.gserviceaccount.com
anthropic-efs-transcripts@anthropic-storage-us.iam.gserviceaccount.com
anthropic-efs-review@anthropic-storage-us.iam.gserviceaccount.com
```

The eighth is your project's own Cloud Storage service agent, which uses the bucket's encryption key. Replace the digits with your project's number:

```
service-123456789012@gs-project-accounts.iam.gserviceaccount.com
```

Tell the admins that each address takes the prefix `serviceAccount:` when it goes into a policy. If the accounts aren't allowed, the Terraform apply stops with an error such as "One or more users named in the policy do not belong to a permitted customer."